A crossword-construction app promises setters a peek at why the agent chose each word. The developer goes looking for a switch to make the agent deliberate before answering, and plans to copy that deliberation from the event stream into a sidebar.

The first half needs no work, because extended thinking is on by default in Claude Managed Agents sessions. The second half won't work as planned. A session's event stream does include `agent.thinking` events, but these signal thinking progress and carry no thinking content, so there is no text in them to copy.

Those events still have a use in the app: when one arrives, the sidebar can show an indicator that the agent is thinking. For the explanations that setters were promised, the developer has to rely on what the agent says in its messages, for example by asking in the agent's system prompt for a short rationale with each suggestion.